`speed-to-lead`, a skill in Anthropic's Small Business plugin, takes over new inquiries from the inbox-manager skill: web form notifications, inbound inquiries, and "do you handle…" questions from strangers. It qualifies the lead, writes the instant reply with real meeting times, and flags hot leads for a human. The inquiry remains draft-only after the handoff. `speed-to-lead` never sends on its own, and the reply waits for the owner's yes like every other draft from the inbox.